Before approving a dedicated workspace for a bus operator, the engineering manager at a timetable-assistant company asks her developer which parts of the setup will stick. The operator holds its own Amazon S3 bucket.

Creating a workspace with Enterprise Frontier Safeguards (EFS) on Claude Platform, linked to one customer, brings several lasting effects. Access Transparency turns on for that workspace permanently. The customer's bucket becomes tied to the vendor's Anthropic organization from its first successful attach, and a Google Cloud Storage bucket behaves the same way. The workspace's customer can't be changed or removed, and attaching a key is permanent too.

EFS also has a rule against protected health information, which the developer reads, along with what EFS changes, before creating the workspace. During the beta, the Anthropic account team is consulted before the attach.